The **OAuth apps** page in the Claude Console is where a Sign in with Claude (beta) app is created. Clicking **Create** opens a form with these fields:

* **App name:** what users see when they approve a sign-in.
* **What the app can do:** only **Sign in with Claude for individuals**.
* **Authentication mode:** your chosen client type.
* **Redirect URI:** the address in your product, or on your connector's authorization server, that the browser returns to after sign-in.

You also select a checkbox to accept the Linked Identity Terms on behalf of your organization.